**Q: Claude API, beta organization endpoints. Path for listing API keys?**

Send a GET request to the base path of the API keys resource:

```
GET /v1/organizations/api_keys
```

This is the List API Keys endpoint of the Claude API's beta organization API. It is the only one of the six API key endpoints whose path carries no key ID. The other five, which are Retrieve, Update, Enable, Disable and Revoke API Key, extend this path with `{api_key_id}` to name a single key. For example, looking up one key by its ID uses `GET /v1/organizations/api_keys/{api_key_id}`.